**US-only inference on Claude 4.6 and later**

Holding inference to the United States takes two steps for Claude 4.6 and later models: make `us` the workspace's default inference geography, and allow no geography other than `us`. Choosing a US AWS region for the workspace does not accomplish it, because the region only decides which address the desktop app calls. This behavior applies when Claude Desktop on third-party (3P), the mode with an organization-configured inference provider, is connected to Claude Platform on AWS.